# Troubleshooting: tool and response messages in the Rust MCP tutorial client

These entries cover messages printed by the Rust chatbot client from the Model Context Protocol (MCP) "Build an MCP client" tutorial, which connects Claude to an MCP server.

**`Unable to list tools from server`**
Look at the server first. Confirm that it starts successfully and that it communicates over stdio (standard input and output).

**`[... failed: ...]`**
The server rejected a tool call. The client passes the same message to Claude as a failed `tool_result`, which leaves room for a retry with different arguments.

**`Tool ... declares an output schema but returned no structured content`**
**`Structured content from tool ... does not match its output schema`**
Both messages point to the same kind of fault. A tool can declare an `outputSchema` that describes its structured result, and the result that the server returned does not satisfy the server's own declaration. The first message appears when structured content is absent, the second when it is present but does not match.

**`Anthropic request failed with ...`**
This one comes from the call to the Anthropic Messages API, not from the MCP server. The status is printed first and the response body comes after it. Read the body, because it names the cause, for example an invalid key or insufficient credits.

**`[Stopped after 10 tool-use turns]`**
The query hit `MAX_TOOL_TURNS`, the constant that limits how many rounds of tool use one query may take. Increase the constant if the workflow needs more rounds than that.